**The mods API in Claude Code**

The mods API is the set of methods that a Claude Code mod calls to act. With it, a mod adds commands for the user and tools for Claude, calls a model, runs work on a timer between events, messages other sessions, and reaches the file system, processes and the network. A mod's code runs in hooks, and two parts split the work. Events, such as `session.start`, decide when a hook runs. The mods API is what the hook calls once it is running, and each hook gets it as the `$` argument.